**Comparison: four building blocks for financial agents on AWS**

Alongside Claude and Amazon Bedrock, Anthropic's financial services guide to building autonomous AI agents lists four services and solutions that support agentic development on AWS. Each has a separate job.

| Component | Role stated in the guide |
|---|---|
| Financial Analysis Solution (FAS) | Building custom financial services agents |
| Model Context Protocol (MCP) | Giving agents secure access to relevant data and tools |
| Strands Agents SDK | Building and running agents with minimal code |
| Amazon Bedrock AgentCore | Deploying and operating agents at scale |

FAS and the Strands Agents SDK both concern building agents, but the guide describes them differently. FAS, which comes from Anthropic, is a production-ready foundation geared specifically toward financial services use cases. It speeds up development through pre-built integrations with over 10 financial data providers, and institutions can use it in addition to Claude in Bedrock. The Strands Agents SDK is characterized by how little code it takes to build an agent and run it.

MCP answers another question, namely how an agent reaches the information and tools relevant to its task. Secure access to those resources is the function assigned to it.

AgentCore covers deployment and operation. The guide labels it IaaS, short for infrastructure as a service, and ties it to putting agents into service and operating them at scale.